Twelve months is the window that the research-agent demo in Anthropic's anthropics/claude-agent-sdk-demos repository sets for product launches in a competitive analysis. Those launches are listed with partnerships and acquisitions, leadership changes, and funding rounds under the heading Recent Developments. The publicly stated roadmap, analyst predictions and growth trajectory come next, under Strategic Direction. These two headings are the last of the five in the demo's `/competitive-analysis` slash command.